# Decision guide: acting on agent feedback from a Claude tool evaluation

After running the Claude Cookbook "Tool evaluation" recipe (September 2025), you have a Feedback section for each task, written by the agent that used your tool. The recipe is a Python agent loop on the Anthropic SDK, configured for `claude-sonnet-4-6`. The suggestions in its sample report, which evaluated an example `calculator` tool, fall into three kinds of change. Matching a complaint to its kind tells you which part of the tool to edit.

**The agent did not know the rules in advance: edit the description.**
This fits cases where the tool can do the job but the agent guessed the wrong form, such as writing `^` when the calculator needed `**`. The sample feedback advised describing the accepted syntax, listing which functions or libraries are available, stating limitations, and adding example operations. The stated aim was to spare the model trial and error.

**The agent failed and had no pointer to a fix: edit the error messages.**
On the mortgage payment task, the agent tried several rounding methods in a row without success. Its feedback asked for messages that give the reason for a failure and suggest an alternative.

**The agent needed something the tool lacks: edit the functionality.**
A description can warn that a function is missing but cannot supply it. Agents proposed that the calculator support `round()`, `sqrt()`, `sin()`, `cos()` and the `math` module. The agent on the quadratic equation task also suggested accepting several syntax styles for common operations like exponentiation.

The options can be combined. The mortgage agent's five suggestions covered all three kinds for the same tool.